Omar builds a design-review tool for business customers on a Stytch B2B project. One customer's IT team wants to grant and revoke access to his Model Context Protocol (MCP) server from its own admin console, using the staff directory that it already runs.

Stytch supports that through the accepting role of the MCP Enterprise-Managed Authorization extension. The customer's workforce identity provider (IdP), which is external to Stytch, issues an ID-JAG (Identity Assertion JWT Authorization Grant). Connected Apps in Stytch B2B projects then exchange that ID-JAG for a Stytch access token through the JWT bearer grant, `urn:ietf:params:oauth:grant-type:jwt-bearer`. The status is Available, meaning a production release with no pre-release label.

Omar uses Connected Apps in his B2B project for the exchange. The customer supplies an IdP that issues ID-JAGs and an MCP client that supports the extension, which is opt-in and never active by default.